The number 21,333 marks where the SDK starts requiring streamed responses in a migration to Claude Sonnet 5.6. A coding workload that ran without thinking under a limit of 4,096 and moves to 20,000 doesn't cross it. One that began at 8,000 and adds the recommended 16,000 or so for `low` effort does, and must stream. The Messages API value compared against 21,333 is `max_tokens`.